A consultant is advising two clients. One sorts customer emails using a prompt packed with worked examples; the other runs a chat assistant with lengthy standing instructions and conversations of about ten exchanges. Each asks what kind of savings reusing context might bring.

Anthropic's announcement of prompt caching, which caches frequently used context between API calls, reported a figure for each pattern, measured as time to first token (the wait before a response begins) and cost. Many-shot prompting, meaning a prompt with many examples, on a 10,000-token prompt went from 1.6s to 1.1s (-31%), and cost fell 86%. A 10-turn conversation with a long system prompt went from about 10s to about 2.5s (-75%), and cost fell 53%. In those results the many-shot case saved more on cost, while the conversation gained more in speed.